A coding-challenge site has an agent execute programs uploaded by strangers. The same team also runs an internal agent that builds its release notes, and a developer proposes pointing both at the existing setup to save effort.

For Claude Managed Agents (beta) self-hosted sandboxes, where tools execute in your own container, the rule for untrusted code is one workspace plus one environment per trust boundary. Uploaded programs and internal release work fall on different sides of such a boundary, so each gets its own workspace and its own environment. The separation is yours to arrange, and Anthropic cannot sandbox tool execution inside your container.

In the workspace set aside for submissions, create a dedicated environment in Python:

```python
environment = client.beta.environments.create(
    name="submissions", config={"type": "self_hosted"}
)
```

An environment key covers one environment's work queue, so generate a separate key for it in the Console.